**Q: Links from our Zoom virtual agent keep opening in the wrong place in our Android app. I've already implemented `shouldOverrideUrlLoading`, and I assumed that was all I needed. Am I wrong?**

By the Zoom plugin's guidance, that is only part of the fix. The partner-built Zoom plugin in Anthropic's knowledge-work-plugins repository addresses this on the Android troubleshooting page of its virtual-agent skill, under "Link Opens in Wrong Context". It says to implement both `shouldOverrideUrlLoading` and multi-window behavior.

The page also says to distinguish the `_self` and `_blank` paths explicitly. In your case, keep the `shouldOverrideUrlLoading` implementation, add the multi-window behavior, and make sure your app tells a `_self` link apart from a `_blank` link.